Every Monday, Tomás opens a new conversation with his team's Claude-based review bot and pastes in a text file of bugs it found in earlier weeks. Without that paste, the bot starts from zero.

The memory tool, `memory_20250818`, which Claude 4 models introduced, replaces this ritual. It enables cross-conversation learning: Claude writes what it learns into files under the `/memories` directory, and those files persist when a completely new conversation begins with a fresh `messages` list. The chat history starts over, but the saved files remain, so Claude can read them and apply a pattern learned earlier.

The implementation is client-side, which gives Tomás's application full control over the files. In the Claude Cookbook memory tutorial of May 22, 2025, Claude Sonnet 4.6 saved `/memories/review.md` in one conversation and found it again in the next.